A playtester at a small game studio needs an automated session to keep a button on the keyboard pressed for several seconds, since a quick tap does not trigger the behavior she is checking. The computer toolset of the Claude Messages API has an action for this, `hold_key`, which holds down a key or key combination for a specified duration. Its input, `ComputerHoldKeyInput`, has two fields. `text` is the key or key combination to hold, written in the same key syntax as the toolset's `key` action. `duration` is the time to hold it, in seconds, with a maximum of 300.

```json
{
  "text": "shift",
  "duration": 4
}
```

The block carrying this input is `ComputerHoldKeyToolUseBlock`, with `name: "hold_key"`. A single hold can last up to five minutes and no longer.